The Skills view in Claude Enterprise Analytics reports on every skill in the organization, a skill being a repeatable workflow such as prepping a sales call or reviewing a contract. For each one it shows users, cost per use and total uses. The table can be filtered by group or by product surface, and it can be exported to CSV for further work in a spreadsheet.